The `pia-generation` skill in the privacy-legal plugin of anthropics/claude-for-legal runs a destination check before producing output. If the user has named where the Privacy Impact Assessment is going, such as a channel, a distribution list, a counterparty or "everyone", the skill asks whether that destination is inside the privilege circle. According to the skill, public channels, company-wide lists, counterparty or opposing counsel, vendors, and clients (for work product) waive the protection.